# Troubleshooting National Weather Service calls in the Python MCP weather server

This entry covers the weather server from the Model Context Protocol (MCP) tutorial, built with the Python MCP SDK 2.4.0 or higher. Its tools `get_alerts` and `get_forecast` reach the National Weather Service (NWS) API through one helper:

```python
async def make_nws_request(url: str) -> dict[str, Any] | None:
    """Make a request to the NWS API with proper error handling."""
    headers = {"User-Agent": USER_AGENT, "Accept": "application/geo+json"}
    async with httpx2.AsyncClient() as client:
        try:
            response = await client.get(url, headers=headers, timeout=30.0)
            response.raise_for_status()
            return response.json()
        except Exception:
            return None
```

## "Unable to fetch alerts for CA."

That message comes from a `ToolError`, the exception that a tool raises to report failure. `get_alerts` raises `ToolError(f"Unable to fetch alerts for {state_code}.")` when the request gave no data or when the data has no `"features"` key. The helper answers every exception with `None`, so the message does not reveal which step went wrong. Check the request (its timeout is `30.0`), the `raise_for_status()` call and the `response.json()` call.

## An alert field is `None` despite a default

NWS does not leave out empty alert fields. It sends them as explicit nulls. A default passed to `dict.get` applies only when the key is absent, so it never takes effect for them. Use `or`, where `props` is the properties dictionary of one alert:

```python
event=props.get("event") or "Unknown"
```

## The points request is redirected

`get_forecast` accepts a `latitude` from -90 to 90 and a `longitude` from -180 to 180, and it begins by calling the forecast grid endpoint. NWS redirects coordinates that have more than 4 decimal places, so round them in the URL:

```python
points_url = f"{NWS_API_BASE}/points/{latitude:.4f},{longitude:.4f}"
```

`NWS_API_BASE` is `"https://api.weather.gov"` and `USER_AGENT` is `"weather-app/1.0"`.